**Where conversations and code context go from the Code tab**

Anthropic's API receives the conversations and code context of a Claude Desktop Code tab session by default. When a deployment configures a different model provider, two kinds of session follow that configuration and send their data to it instead: local sessions, which run on the user's machine, and SSH sessions, which run on a remote machine. A local session therefore processes code locally but still sends context to a model provider.